**Is `enforcement_actions` on a Claude API user profile a full history of restrictions and bans? I wanted to look up old ones there.**

No, the `enforcement_actions` list shows only the profile's open actions. Each one has these fields:

- `type`: `restriction` or `ban`
- `id`
- `reason`
- `opened_at`: a time
- `expires_at`: a time or `null`

After a `user_profile.enforcement_action_resolved` event, the resolved action is no longer in the list. That event type belongs to the organization webhooks beta (header `webhooks-2026-10-07`), and Anthropic doesn't send it because delivery isn't live. To see `enforcement_actions` in responses, keep `user-profiles-2026-09-04` and earlier user profiles betas out of the `anthropic-beta` header.